Tomasz designs menus and signage for restaurants. A client has sent him a logo as a vector file, phone photos of the dining room, an animated banner from an old website, and a few pictures saved from the web in a format he rarely sees. He would like to discuss them with Claude and asks himself which ones it can take.

The image formats that Claude can understand are listed on Anthropic's Claude product overview page as common ones like .png, .jpg, .jpeg, .gif, .svg and .webp. Tomasz can match his files to that list: a logo saved as .svg, photos saved as .jpg or .jpeg, a banner in .gif, and web pictures in .webp are all named there, as is .png. The page introduces the list with the word "like", so it gives these six as examples of common formats.